**Claude Enterprise org, OTEL collector in place. How do I pull one user's Claude for Outlook conversation?**

Start from the `agent.query` spans, the root span that Claude for M365 (Excel, PowerPoint, Word, and Outlook) emits for each user turn:

1. Filter them by the person, using `user.email` or `user.account_uuid`, and by `session.id`.
2. Sort the results by timestamp.
3. For each turn, read `user.message` for the prompt and `document.url` for the document.

That gives you the ordered list of prompts in a Claude Enterprise deployment. To add the tool activity, follow each span's trace ID down to its `agent.tool_execution` spans. A turn cut off by closing or reloading the task pane usually still appears with an error status, but its prompt can be missing.